Claude in Chrome, the extension that lets Claude act in a user's browser, was extended to all paid plans on December 18, 2025, when Anthropic added Pro, Team and Enterprise. On Team and Enterprise plans, admins can enable or disable the extension org-wide and can configure site allowlists and blocklists. Anthropic's announcement also carries an undated update saying that Claude in Chrome is now generally available.